`memories.create` takes a path to write to, whereas `memories.update` takes the ID of a memory that already exists. Both belong to `client.beta.memory_stores` in the Python SDK and act on a Claude Managed Agents memory store (public beta), where each memory is one text file. The store ID comes first in a create. In an update, the `mem_...` ID comes first and the store is named with `memory_store_id`.

```python
note = client.beta.memory_stores.memories.create(
    store.id,
    path="/notes/release.md",
    content="Releases ship on Tuesdays.",
)

client.beta.memory_stores.memories.update(
    note.id,
    memory_store_id=store.id,
    content="Releases ship on Thursdays.",
)
```